Kenji, a platform engineer at a manufacturer, has been asked to connect one agent to three internal systems. He also needs it to use historical data in testing and live data after launch without rewiring every connection.

Anthropic's article "Don't let infrastructure slow down your agent build" (December 14, 2026) answers this with an MCP gateway, a single authenticated endpoint in front of the MCP servers through which an agent reaches company systems. Without one, each system is a separate integration with a separate approval.

The week-one request is one endpoint for all systems, with a separate service identity and route for evals (the agent's scored tests) and for production. Platform and security teams usually own it. Two things can slow it down: designing authentication and opening a network path to private systems. Kenji raises both with the security team at the start.